**Finding stale paths and conflicting instruction files in Claude Code**

When Claude Code configuration refers to outdated paths or commands, or when instruction files contradict each other, an audit can surface those problems. Since the September 25, 2026 release, version 2.1.283, those three kinds of finding led the audit's report, while thinking keywords documented by Claude Code were left in place. The audit is named `prompt-audit`, and either of these commands starts it:

```
/doctor prompt-audit
/checkup prompt-audit
```